**Is there a "best" number of thinking turns to retain? I'd like to set it once and forget it.**

The right value depends on which resource you want to protect. For `clear_thinking_20251015`, the thinking block clearing strategy in Claude API context editing (beta, header `context-management-2025-06-27`), `keep` balances prompt cache performance against room in the context window.

Thinking blocks that stay in context leave the prompt cache intact, which allows cache hits and lowers input token costs. Clearing blocks saves context space, but the cache is invalidated at the point where the clearing happens.

When caching is the priority, retain more thinking, up to `"keep": "all"`. When window availability is the priority, choose a small count such as `{"type": "thinking_turns", "value": 1}` and accept the invalidation.